The podmioty skill in the Lawtern plugin for Claude verifies a counterparty, client or company in registers. Those named in the marketplace listing include KRS (an extract and the history of representation), CEIDG, REGON, the VAT White List (Biała Lista VAT) and bank account, VIES, and beneficial owners (CRBR). The listing describes Lawtern's answers as informational and not as legal advice.